**`syncClaudeAiSkills`**

`syncClaudeAiSkills` is a Claude Code setting that controls whether skills enabled on a claude.ai account are downloaded. Setting it to `false` in user settings stops the download in that machine's terminal sessions:

```json
{
  "syncClaudeAiSkills": false
}
```

An organization can place the same key in managed settings. The user-settings form is scoped to one machine's terminal sessions.